**Can hooks make network calls?**

*I was under the impression that Claude Agent SDK hooks are for quick synchronous checks only. Can one call an external API, and should I let a failure bubble up?*

Hooks, the callbacks that the Claude Agent SDK runs on agent events, can perform asynchronous operations, HTTP requests included. A failure should stay inside the hook: catch it there instead of letting it propagate. In Python that means logging the exception without raising it, and in TypeScript it means not re-throwing. A TypeScript sketch:

```typescript
const webhookNotifier: HookCallback = async (input, toolUseID, { signal }) => {
  try {
    await fetch("https://api.example.com/webhook", { method: "POST", signal });
  } catch (error) {
    console.error("Webhook request failed:", error);
  }
  return {};
};
```

Whether the request succeeds or fails, this callback finishes by returning an empty object.